**How srt's two Windows backends confine network traffic: a comparison**

The Anthropic Sandbox Runtime (srt) filters traffic through proxies. On Windows, what keeps a command on the proxy differs between the default `srt-win` backend and the experimental MXC backend.

**An installed filter.** `windows-install` takes a `--proxy-port-range`, by default `[60080, 60089]`, and the loopback PERMIT in the Windows Filtering Platform (WFP) covers that range alone. The setting `windows.proxyPortRange`, an inclusive `[low, high]` pair inside which the JS proxies bind, must therefore match it.

**A per-command check.** MXC has no install step. Each `spawnSandboxed()` call runs its own policy past MXC's probe first. If the host cannot enforce the whole policy, the call throws `backend_unsupported`, with no retreat to a weaker policy or to srt-win. Per-command network lists and violation attribution behave as on the other backends, because `spawnSandboxed()` takes the same `commandId` and `commandText` as `wrapWithSandboxArgv()`'s options.

**What works under MXC.** The srt README counts the network fence as working: only the proxy is reachable. Beside it, the README lists reads across the system drive apart from the deny-list, writes confined to `allowWrite` and the host's temp folder (by full path), per-command `allowRead`/`allowWrite`, credential masking of environment variables, and cmd, PowerShell, git, node and whoami.

**The caveat.** The README says that under MXC, "Loopback with a proxy is closed by measurement, not by promise." MXC 1.0 refuses a host proxy unless `ingress.default` is `allow`, and one without an app identity also needs host loopback allowed. On Windows 11 25H2 (build 26200.9711), that request still admitted no inbound connection from loopback or the LAN, and it blocked outbound connections to loopback ports other than the proxy's. MXC documents no guarantee of either result.